**New to plugins here. Is there any way for Claude to look up my Scriptivox credits, or what the service costs, while we're chatting?**

The Scriptivox transcription plugin includes tools named for those lookups; a tool is an action that the plugin lets Claude call. Three concern your own account: `get_account`, `get_credits` and `get_billing_history`. Three concern the product itself: `get_pricing`, `get_product_info` and `get_supported_languages`. For your two questions, the relevant names are `get_credits` and `get_pricing`. Looking up credits is separate from buying them: according to the plugin's Claude marketplace listing, Claude never pays for anything, and on API credits it can hand you a checkout link where you pay yourself.